Moving a Claude API call in C# from `client.Messages.*` to `client.Beta.Messages.*` requires changing the request parameter type too, even though its short name stays the same. Anthropic's official C# SDK has a non-beta class for the first path and a beta class for the second. C# aliases can keep the two apart within one file. The class that exists in both namespaces is `MessageCreateParams`.

```csharp
using NonBetaParams = Anthropic.Models.Messages.MessageCreateParams;
using BetaParams = Anthropic.Models.Beta.Messages.MessageCreateParams;
```